A customer service coordinator has to phone buyers whose orders will ship late. When one job is moved to rescue its date, she needs to know which other orders pay for it.

Reschedule proposals from the `daily-production-report` skill, part of Anthropic's Claude for Manufacturing plugin, must supply that. Each one lists every job the move pushes and where each lands, and names the commitments still not met after the move. In the example in the skill's file `reschedule-scope.md`, job 4471 runs on cell B instead of cell A, and the proposal continues: "That pushes 4402 to second shift, where it still makes its date; 4390 now misses by one day." That gives one displacement with its outcome and one casualty named.

The file also warns: "A proposal that claims nothing misses is the one to distrust most."